**Anthropic Human Review is turned off at save**

Anthropic Human Review stops for a Claude Platform workspace when an admin saves the Enterprise Frontier Safeguards (EFS) settings for it. The Claude Console makes this change itself, because the EFS beta always runs with Anthropic Human Review off. From then on, the organization carries the responsibility for reviewing any Safety Cases that Anthropic sends, so it should decide which team members do that work.